# How to pull Shopify data for the inventory-planner skill

Shopify is the preferred data source for the inventory-planner skill in Anthropic's Small Business plugin. These steps follow the skill's instructions to Claude.

1. **Pull orders with line items.** The lookback window is at least 90 days. It extends to 400 days if seasonality is in scope.
2. **Pull inventory levels per variant per location.** The `get-inventory-levels` call takes one `productId` per call, so loop over the products that the run needs.
3. **Pull product and variant records.** These supply cost, price and vendor.
4. **Remove cancelled and refunded orders.** They are excluded from units sold.
5. **Decide whether to total stock across locations.** Add locations together only if the owner sells from one pool. In any other case stockouts happen per location, and a total hides them.
6. **Measure velocity per variant.** Velocity, the rate at which an item sells, belongs at the variant level. The skill's example is a shirt that sells fine in medium and never in XL, which looks healthy when viewed at the product level.
7. **Check for bundles and kits.** Selling a bundle consumes the stock of its components. If the store uses bundles, ask the owner how components are tracked before trusting the numbers.

Steps 1 to 3 gather the data, and steps 4 to 7 cover the four hazards that the skill tells Claude to watch for in Shopify stores: cancelled and refunded orders, multi-location inventory, variants, and bundles.